**Q: I'm building a Claude Code artifact that explains text-encoding bugs, so I need the replacement character to actually appear on the page. The publish gets refused. Any way around it?**

Yes. Write the character as an HTML character reference in place of the literal one:

```html
<p>The replacement character looks like this: &#xFFFD;</p>
```

Claude Code refuses to publish an artifact whose source text contains a literal `U+FFFD`, a character usually left where an earlier edit or paste lost something. Writing `&#xFFFD;` keeps the literal out of the file and still shows the character on the page. The refusal message names the line and column of the first occurrence, so swap that one and any others, then publish again.